**Who can start PR Steward on your pull requests**

Adding the `claude-pr-steward-watching` label or commenting `@claude steward` asks Claude Code's PR Steward agent to start on a GitHub pull request. Two of your personal claude.ai options make it wait for that request, and they differ in who may send it. To let both you and teammates with write access start it, select **Only when tagged**. To be the only person who can start it on your pull requests, select **Off**. Both are in **Settings > Code**, under **PR Steward**.